**Bulk and non-bulk tools in the IPGeolocation.io MCP Server: a comparison**

The IPGeolocation.io MCP Server, a plugin that gives Claude a set of named tools, has bulk-named tools in three areas only. The table compares several areas on that point.

| Area | Tools without "bulk" in the name | Bulk-named tool |
|---|---|---|
| IP lookup | `lookup_ip` | `bulk_lookup_ip` |
| IP security | `check_security` | `bulk_security_check` |
| User-agent parsing | `parse_user_agent` | `bulk_parse_user_agent` |
| Abuse contact lookup | `get_abuse_contact` | none |
| Timezone lookups and conversions | `get_timezone`, `convert_timezone` | none |
| Astronomy data | `get_astronomy`, `get_astronomy_time_series` | none |

The naming is not fully regular. For IP lookup and user-agent parsing, the bulk name is the plain name with `bulk_` placed in front. The security pair reverses the word order: `check_security` sits beside `bulk_security_check`.

The timezone and astronomy areas each have two tools, but neither pair is split into plain and bulk. The second timezone tool is named for conversion, and the second astronomy tool is named for a time series. Abuse contact lookup has the single tool `get_abuse_contact`.

**The cap.** By default, a bulk operation in this MCP server is limited to 1,000 items per request. As an example, a list of 2,500 IP addresses would exceed that default in a single request. At 1,000 items each, it divides into three requests: 1,000, 1,000 and 500 items.